**I haven't decided yet whether our TLS-intercepting proxy will exempt or inspect the Claude Enterprise MCP tunnel client. Anything I can ask the network team for today?**

Three settings apply under both choices, so you can request them now:

1. Pass the `anthropic-beta` header unchanged in the requests that the setup component (`setup`) sends to `api.anthropic.com`.
2. Keep the `Authorization` header out of the forward proxy's logs.
3. If you use Tenant Restrictions, the network-level access control feature, keep `api.anthropic.com` under interception and include the organization that owns the tunnel in the Tenant Restrictions list.

The third item doesn't apply without Tenant Restrictions. After you decide between exempting the tunnel client and inspecting all connections, add the settings specific to that choice.